**Q: Do I have to pick the exact block to mark for prompt caching in each request of a Claude Message Batch? With thousands of requests of different shapes, that's tedious.**

No, the API can place the marker for you. On the beta `POST /v1/messages/batches` endpoint, each request's `params` accepts an optional top-level `cache_control` parameter, of type `BetaCacheControlEphemeral` or null. When you set it, a cache_control marker is automatically applied to the last cacheable block in that request. "Top-level" means that it sits directly in `params`, next to `model` and `messages`, instead of on an individual content block. Since `params` describes a single request, set `cache_control` in each request where you want the automatic marker.